**Getting webshop, ERP and CRM data into Claude**

A company whose records sit in a webshop, an ERP (enterprise resource planning system) and a CRM (customer relationship management system) can reach that data from Claude in two steps. First, the business systems are connected to a data warehouse of the company's own, which is what Millentic does. Second, a connector carries the data into Claude. That connector appears in the Claude marketplace under the name Millentic.